**Q: Quick check on the Shipt plugin for Claude. My understanding is that it handles the whole order inside the chat, checkout included. Right?**

Not quite, going by how the Shipt plugin's Claude marketplace listing describes it. The listing says that Shipt helps users do four things through Claude: find available grocery retailers, browse products, build and edit a private cart, and continue checkout in the Shipt shopping experience. The first three match your picture, since finding a retailer, looking through products and changing the cart are all things the plugin helps with. For checkout, the listing's wording is different: the plugin helps you continue that step in Shipt's own shopping experience.